Marco, a contractor automating a client's reorganization in Zoom, needs to create new groups, change existing ones and remove old ones. He searches the Zoom plugin's classic OAuth scopes reference for `division:write:admin` and gets no match. The reference, `skills/oauth/references/classic-scopes.md` in the `partner-built/zoom-plugin` folder of Anthropic's knowledge-work-plugins repository, spells this scope `division:wirte:admin`, with "wirte" where he expected "write". It sits under the Zoom User category with the description "View and manage divisions". A scope is a named permission that an app requests through OAuth, and this one is associated with five APIs: Create a division, Update a division, Get a division, Assign a division and Delete a division. Searching for `division:wirte:admin` or simply `division:` takes Marco to the entry he needs.